**Q: Since Anthropic makes Claude, I assume its lawyers trust the output enough to skip checking citations?**

They don't skip it. Anthropic's December 2025 guidance for legal professionals adopting AI, drawn from Associate General Counsel Mark Pike's experience, is to build in human oversight because AI can still hallucinate. It says to always verify citations and outputs, and to use AI for the first pass, triage and drafting, not final judgment. Pike's workflows route to lawyers for approval, not around them. He said: "We know that AI systems can still hallucinate, and we want to make sure that we're verifying and checking citations to make sure the AI is not making things up."